To compute HMAC-SHA256 hashes for Zoom webhooks, a server needs the webhook secret token, which is found on the Feature page of the Zoom app. The Zoom plugin's Express.js example in Anthropic's knowledge-work-plugins repository keeps this value in the environment. Its constant `WEBHOOK_SECRET_TOKEN` is assigned from `process.env.ZOOM_WEBHOOK_SECRET`, so the variable to set is `ZOOM_WEBHOOK_SECRET`.

```javascript
// Zoom webhook secret token (from your app's Feature page)
const WEBHOOK_SECRET_TOKEN = process.env.ZOOM_WEBHOOK_SECRET;
```